The Agent Skills specification defines the format for skills, the folders of instructions, scripts, and resources that Claude loads for specialized tasks. It is published as an open standard at agentskills.io. Skills that a person creates are therefore not locked to Claude: the same format works across AI platforms and tools that adopt the standard. Developers implementing skills support in their own platforms can use a reference Python SDK.